**`CompactBeforeNextTurn()` at the start and end of a run**

`CompactBeforeNextTurn()`, the method of the Anthropic Go SDK's tool runner that schedules a summary of the conversation (beta `compact-2026-09-04`), has defined behavior at both edges of a run. Called during the last turn, it makes the runner compact and then stop, so the compaction response is the last message of the run. Called before the first turn, it makes the compaction the first request. The exception to that second rule is a runner that starts by resuming a stopped turn.